Priya is building a Windows desktop app for an online coding bootcamp, where a class splits into small groups. She wants to know when a teaching assistant has been given the right to run those groups, and when a student is granted or stripped of the right to take part in one.

The Zoom Video SDK for Windows calls breakout rooms subsessions and reports both changes through `IZoomVideoSDKDelegate`, the interface whose callback methods receive SDK events. `onSubSessionManagerHandle` is called when the user gains subsession manager privilege. `onSubSessionParticipantHandle` is called when the user gains or loses subsession participant privileges, so it covers both directions.

```cpp
void onSubSessionManagerHandle(IZoomVideoSDKSubSessionManager* pManager) override {
    // Called when user gains subsession manager privilege
}

void onSubSessionParticipantHandle(IZoomVideoSDKSubSessionParticipant* pParticipant) override {
    // Called when user gains/loses subsession participant privileges
}
```

Priya overrides both in her delegate class. The Zoom plugin's delegate methods reference requires every delegate method to be implemented, even if empty.